A product owner agrees with most of a proposed change but wants the analytics call dropped, and would rather not write a paragraph explaining it. In a plan built with the html-plan plugin, the `doc-calls` block (changes drawn as call trees) lets a reader strike or comment on any marked row. The two buttons appear on hover, or after a tap. Striking a row removes its subtree along with it, and the response the reader pastes back to Claude lists the struck row.

```
?   trackScheduled()   @ web/src/metrics.ts:14   -- proposed; strike it if not wanted
```

Authors have two extras. Adding `files` to the block shows a pane of the files touched, and `<template for="symbol">…</template>` attaches any other block to a row. The html-plan skill advises keeping a single tree under about 15 rows in a plan.